**34.162.46.92/32 and its four companions**

`34.162.46.92/32`, `34.162.102.82/32`, `34.162.136.91/32`, `34.162.142.92/32` and `34.162.183.95/32` make up Anthropic's phased-out IP addresses. All five are outbound addresses, the kind from which Anthropic sends requests to customer systems, and Anthropic no longer uses them. Remove them from any firewall rule or IP allowlist that still names them. The fixed outbound IPv4 ranges that Anthropic lists are `160.79.104.0/21` and `153.61.208.0/20`.